**Porting note: replacing refusal fallback middleware when moving to Rust**

Teams that bring a Claude API application over to the Rust SDK (crate `anthropic`, in beta) will find no refusal fallback middleware in it. A refusal is a response in which the model declines the request, and a fallback hands that request to another model. Three pieces of Rust work cover the gap.

*Seeing a refusal.* On a response from `client.messages().create(...)`, compare the stop reason and read the details beside it:

```rust
use anthropic::types::messages::StopReason;

match message.stop_reason {
    Some(StopReason::Refusal) => eprintln!("Refused: {:?}", message.stop_details),
    _ => println!("{}", message.text()),
}
```

*Letting the server fall back.* The replacement for middleware is server-side `fallbacks`, a beta feature sent through the beta client:

```rust
use anthropic::types::beta::messages::{BetaFallbacksParam, BetaMessageParam, MessageCreateParams};

let client = anthropic::Client::from_env()?;
let params = MessageCreateParams::new("claude-opus-5-6", [BetaMessageParam::user("Hello")], 16000)
    .add_beta("server-side-fallback-2026-07-01")
    .fallbacks(BetaFallbacksParam::Default);
let message = client.beta().messages().create(params).await?;
```

Where a platform lacks server-side fallbacks, the application performs the retry on the fallback model itself.

*Cleaning the content.* With `fallbacks` set, `message.content` may include a block for which `block.kind() == "fallback"`. That block marks a boundary: thinking and tool calls that sit before it are the work of the model that refused. Delete those from `message.content` first, and only then call `tool_uses()` or pass the message to `add_message()` to continue the conversation. The `fallback` block itself is not deleted.